Every time a ferry operator's timetable changes, a scheduled job should tell a running agent about it and log what the agent does next. The developer's first draft wraps the same command she uses to chat with the agent by hand and pipes text into it.

That command, `ant beta:sessions connect` (in `ant` CLI 1.32.0 or later), is the wrong tool for unattended work. Its terminal view of a Claude Managed Agents session needs an interactive terminal, which a scheduled job doesn't have. For scripts, the `ant` CLI offers two other commands that work with the session's events: `ant beta:sessions:events stream` and `ant beta:sessions:events send`. The job uses `send` for the timetable update and `stream` for the activity it wants to log. She can still run `ant beta:sessions connect` at her own keyboard when she wants to follow the transcript and steer manually.